Scholar Sidekick is an MCP (Model Context Protocol) plugin listed in the Claude marketplace for work with scholarly references. Given an identifier such as a DOI, PMID or arXiv ID, it resolves the identifier into structured bibliographic metadata. It also formats citations in 10,000+ CSL (Citation Style Language) styles and exports references to file formats such as BibTeX and RIS. Beyond resolving, formatting and exporting, the plugin runs three kinds of check on a citation: whether the work has been retracted, whether it is open access, and whether the cited title matches the record at the cited identifier.